Cross-site request forgery (CSRF) protection covers the allow button on a connector's permission screen when people sign up with Claude from that connector (beta). Build the button as a `POST` form, and tie the CSRF token to the session. A related rule concerns embedding: your authorization server must not let other sites show the permission screen in a frame. Both measures help make sure that the account the person sees on the screen is the account that connects.